To cut the number of questions a plant person faces, material that Claude can read is gathered early and material that has to be asked comes later. That reasoning fixes a ten-group sequence: Systems first, then Documents, then Export folder and dropped files, Time configuration, Vocabulary and report depth, Sites, Capability profile and machining data, the group for Standards, clauses and approved suppliers, Templates, and finally Commercial rates. This is the order of the interview in the `onboarding` skill of the Claude for Manufacturing plugin.